`NEXT-DIRECTIONS.md` is the version plan written by Anthropic's launch-your-agent skill for a Claude Managed Agent. Whenever something doesn't belong in v0, the first version, it is added at that moment and slotted into a numbered later version (v1, v2, …) with the exact mechanism and a doc link. Entries include approval-gated write actions, network allowlists, vault credentials not in hand, multiagent stages, self-hosted sandboxes and Dreams (memory consolidation). It is meant to read as a sequence of planned releases, not a list of cuts.